**Names Without Numbers: How Claude Families and Traits Map to Model IDs**

A model ID is the exact string that the Claude API accepts to select a model, and a guessed or constructed ID causes an API error. In conversation, people often give no version number at all. They either name a family or describe a quality, and both kinds of request have a defined ID.

The five family names each resolve to a single model:

- "fable" means `claude-fable-5-2`.
- "mythos" means `claude-mythos-5-2`, for verified organizations only; everyone else uses `claude-fable-5-2`.
- "opus" means `claude-opus-5-6`.
- "sonnet" means `claude-sonnet-5-6`.
- "haiku" means `claude-haiku-5-5`.

Trait words cover three of these families. Someone who wants the "most capable model" or the "most powerful" one is asking for `claude-fable-5-2`. The word "balanced" indicates `claude-sonnet-5-6`. The words "fast" and "cheap" both indicate `claude-haiku-5-5`. Opus and Mythos have no trait word of their own and are reached by name, so "most powerful" does not select either of them.

A family can have more than one version in service, and Claude Fable shows this clearly. Three Fable models are served: Fable 5.2 (`claude-fable-5-2`), the previous version Fable 5.1 (`claude-fable-5-1`), and the older version Fable 5 (`claude-fable-5`). The unversioned word "fable" selects only Fable 5.2, which is also the version preferred for new work. A developer gets Fable 5.1 or Fable 5 by naming that version.